# Worked example: paging through MCP search results

The mcp-builder skill's SDK v2 guide for Node/TypeScript MCP servers (anthropics/skills on GitHub) gives list and search tools two arguments, `limit` and `offset`, and has them report where the next page begins. Its code builds the page object as follows:

```typescript
const nextOffset = offset + users.length;
const hasMore = data.total > nextOffset;
const page = {
  total: data.total,
  count: users.length,
  offset,
  users,
  has_more: hasMore,
  ...(hasMore ? { next_offset: nextOffset } : {})
};
```

Suppose a user search matches 45 people and the caller asks for `limit` 20.

**First call, `offset` 0.** Twenty users come back, so `nextOffset` is 20. Since 45 is greater than 20, `has_more` is true and `next_offset` is 20. If the caller chose Markdown output, the guide advises ending the text with how to continue, for example `More results: call again with offset=20.`

**Last call, `offset` 40.** Five users remain, so `count` is 5 and `nextOffset` is 45. The total is not greater than 45, which makes `has_more` false. The conditional spread adds nothing, and the page has no `next_offset` field at all.

**A first call that is too long.** The guide caps responses with a `CHARACTER_LIMIT` and says to stay under it by returning fewer items, never by cutting text. If the first page is rebuilt with 10 users instead of 20, `nextOffset` becomes 10, because it depends on `users.length` and not on `limit`. `next_offset` then points at the first item left out. The JSON text also still matches `structuredContent`, the structured copy of the data in the tool result.